**Example of a Claude Code mod with an interactive pane?**

*I'm building a mod that draws a pane, and I want keyboard-driven buttons plus my own scrolling. Has anyone published something like that?*

Read the `diff` mod at https://github.com/anthropics/claude-code/tree/main/mods/diff, in the `mods` directory of the anthropics/claude-code repository. It implements the `/diff` pane, and it has both things you describe: buttons bound to keyboard actions, and scrolling that the mod handles itself. The directory holds a complete plugin with its hooks module (the event handlers Claude Code calls) and tests.

To try the result, run `/diff` in an interactive terminal session, where the built-in mod, listed in `/plugin` as `cc-plugin-diff`, takes over the command and draws its pane.